Batch results have no IAM permission of their own on Claude Models on Google Cloud (Anthropic managed). Whoever may read a batch's metadata at `GET /v1/messages/batches/{message_batch_id}` may also download its output at `GET /v1/messages/batches/{message_batch_id}/results`, and that includes holders of `roles/claude.viewer`. The shared permission is `messageBatches.get`. All three predefined roles (viewer, user and admin) have it, along with the permission for `GET /v1/messages/batches`, named `messageBatches.list`.